The Apache License, Version 2.0, covers the Claude SDKs and the `ant` CLI beginning with the first versions that use Claude API version `2026-10-21`. Versions released earlier stay under the MIT License. The switch requires no change to your code. If you keep track of the licenses of your dependencies, update the entries for these packages.